A bad credential in a Claude Managed Agents job stays hidden until the agent first uses it, and so does a blocked host contacted only from the sandbox during a run. A short probe turn exposes both before real work begins: ask the agent to confirm access to the service and list 1-2 items without starting the task. The probe suits jobs with MCP servers, credentials or locked-down hosts and can be skipped when there are no external dependencies. An MCP server host blocked by `limited` networking is caught earlier, as a 400 from `sessions.create()`.